**Reviewing a plugin that Claude made before you rely on it**

*Since Claude wrote the plugin itself, I can just start depending on it for real work, can't I?*

Check it first. A plugin produced by **Create with Claude** in claude.ai or the Claude desktop app should be reviewed before you rely on it. Go to the your plugins page and select the new plugin. Read through the skills, commands, and connectors it contains so you know what Claude put in. If the plugin bundles any connectors, sign in to them from the plugin's page. Finish the review by trying the plugin on the kind of request you made it for.